A marketing coordinator named Tomás is about to join a Monday planning call. He needs a quick picture of what his team has launched through FINNY lately, and he also remembers a spring campaign only by part of its title.

The FINNY connector for Claude, which links a FINNY account to Claude, covers both needs. Tomás can ask in plain language to see his campaigns, and the list comes back ordered newest first, so recent work sits at the top. Each campaign appears with three details: its status, its channels, and its launch date. For the spring campaign, he can ask Claude to search campaigns by name. Among the connector's tools is one called `list_campaigns`.